**Q: Hi all! A community-edited `AGENTS.md` looks harmless today, so I planned to put version one in `system` and only treat later edits as suspicious. Reasonable?**

No, the first version gets the same handling as the later ones. The test for any file or stored memory you send through the Claude API is whether your user would expect Claude to trust it. An `AGENTS.md` or `CLAUDE.md` that other people can edit may well fail that test.

When it fails, the text travels only inside a `tool_result` block, the block that returns a tool's output to Claude. The concern is indirect prompt injection: instructions reaching Claude through outside content. Keep such text out of `role: "system"` messages and out of the text of user messages. In new conversations, leave it out of the top-level `system` prompt as well.